Before committing a quarter of engineering work, a product lead wants to know how settled an optional add-on to the Model Context Protocol (MCP) is. His team keeps a spreadsheet of guesses marked "probably safe" and "risky".

SEP-3392, a Final MCP proposal created on 2026-09-25, replaces such guesses with a maturity lifecycle for MCP extensions. An extension starts as Experimental and may advance to Beta. From there it either becomes Stable as an extension or is promoted into the core specification.

The stage answers three questions for him: which protocol changes are allowed, who approves them, and what stability implementers can expect. He can record each extension's stage in the spreadsheet. An Experimental design, for example, may change or disappear, while Stable behavior is fixed within a protocol revision.